A technical writer drafting instructions for Claude has two style questions: how to phrase the sentences, and whether to add an author and version line to the block of metadata at the top of the file.

The skill-creator skill, in Anthropic's financial-services repository, answers both in its guidelines for SKILL.md, the required file in every skill. On phrasing, it says: "Always use imperative/infinitive form." On metadata, it says to write the YAML frontmatter with `name`, the skill name, and `description`, and adds: "Do not include any other fields in YAML frontmatter." The shape is:

```yaml
---
name: skill-name
description: What the skill does and when to use it.
---
```

The writer's author and version lines therefore stay out. The `description` deserves care, since the guide calls it the skill's primary triggering mechanism.